The refinement step of the Common Room prospect skill (Step 2, "Refine") sets two thresholds. With 50 or more results, Claude is told to summarize them and suggest a filter that would narrow the list. With fewer than 5, it is told to name the criterion to relax. Follow-up requests from the user are handled as changes to the current filter and do not start a new search.